**I never set `parentSettingsBehavior`, so why are Claude Desktop's settings being combined with our policy in the Code tab?**

A gateway is the likely reason. Parent settings are the managed settings that a host application such as Claude Desktop passes to Claude Code when launching it. By default, Claude Code can ignore them when an admin source supplies the policy, and an administrator opts in to combining them by setting `parentSettingsBehavior` to `"merge"` in the highest-priority managed source.

One case differs. In a Claude Desktop Code tab session where a gateway's `code` settings apply, Claude Code merges parent settings with the admin policy by default. A `policyHelper`, the executable that an MDM policy or managed settings file names to compute managed settings at startup, can turn parent merging off.